**Giving `!` shell commands a distinct input border in Claude Code**

A different border color can show at a glance that the Claude Code input box holds a `!` shell command rather than a message. The custom theme token for the border in that state is `bashBorder`, and the token for the regular input box border is `promptBorder`. Put contrasting values for the two under `overrides` in a theme file in `~/.claude/themes/`:

```json
{
  "name": "Shell border",
  "overrides": {
    "promptBorder": "ansi256(244)",
    "bashBorder": "ansi:red"
  }
}
```